A custom role in Claude Enterprise may end up with a lower maximum effort level on a model than it was originally given. This happens when the organization's maximum for that model is set below the role's, in which case the role's value is brought down to the same level. The organization's maximum, which applies to every member, is chosen from the effort level dropdown for the model under Model access in Organization settings > Models and confirmed with "Save." That value is the organization-level effort cap.